**Q: I need a list of Claude model IDs that any Bedrock customer can use on `bedrock-mantle`, for a prototype this week.**

Six models have open access on Claude in Amazon Bedrock, the Messages API served on the `bedrock-mantle` endpoint. Open means that they are available to all Amazon Bedrock customers:

- Claude Fable 5.1: `anthropic.claude-fable-5-1`
- Claude Fable 5: `anthropic.claude-fable-5`
- Claude Opus 4.8: `anthropic.claude-opus-4-8`
- Claude Opus 4.7: `anthropic.claude-opus-4-7`
- Claude Sonnet 5: `anthropic.claude-sonnet-5`
- Claude Haiku 4.5: `anthropic.claude-haiku-4-5`

Amazon Bedrock sets access criteria per model, so one model's status says nothing about another's. For any Claude model outside these six, look up its criteria under Amazon Bedrock model access in the AWS console. Your AWS account also needs model access enabled for the models you plan to call.